**`allowedPluginMcpServers` in Claude Desktop on 3P**

`allowedPluginMcpServers` is a configuration key in Claude Desktop on third-party (3P) that holds a list of URL patterns. It limits the MCP servers that plugins bundle to the ones that the administrator names in the list. An empty list is the strictest value, because it admits no plugin-bundled server at all. The key matters because setting `isLocalDevMcpEnabled` to `false` still allows remote servers bundled by installed plugins, whether those plugins come from the organization's marketplaces or from users.